`MAX_KEY_AGE_SECONDS` in the Claude Tag gateway sample (`gateway/constants.py`) sets how long an issuer's fetched signing keys stay trusted, and choosing its value is a trade-off. A shorter limit cuts the time a withdrawn key remains accepted while the issuer cannot be reached. A longer limit keeps the gateway answering through a longer outage. The README asks operators to set it to suit their own risk before production.